# True or false: six claims about Claude fast mode

Fast mode is the option, set with `speed: "fast"` on a Messages API request, that runs a supported Claude model with up to 2.5x higher output tokens per second. Judge each claim before reading the answer.

**1. Any Claude model accepts a fast request.**
False. A model without fast mode support returns an error, with one special case covered in the next claim. A supported model that runs the request at fast speed reports `"fast"` in the response field `usage.speed`.

**2. Claude Opus 4.6 always rejects `speed: "fast"`.**
False. It lacks fast mode, yet adding the `fast-mode-2026-02-01` beta header lets the call succeed at standard speed, with `usage.speed` set to `"standard"`.

**3. That header has the same effect for Claude Opus 4.6 on every platform.**
False. Claude Models on Google Cloud (Anthropic managed) responds with `400` even when the header is present.

**4. Running out of fast mode headroom produces an error.**
True. Exceeding the rate limits, the ramp limits that apply after a sharp usage increase, or the available capacity returns `429` or `529`.

**5. Every fast mode `429` must be retried by hand.**
False. The Anthropic SDKs retry it up to two times by default and honor the `retry-after` header's delay first. That delay is typically short because the limits use continuous token replenishment.

**6. Fast mode works with the Batch API or a Priority Tier commitment.**
False on both counts. It is unavailable with either one.